A new copywriter starts on Monday, and the agency's administrator cannot get her into Claude. The company's Claude Enterprise organization shows free seats, yet "Add member" is unavailable.

The thing to check is invitations that were sent and never accepted. On Claude Enterprise plans, pending invitations count toward the seat limit, unlike members set to "No seat assigned," who stay in the organization without access and are not counted. An invitation to someone who never joined the agency is therefore still taking up room.

There are two ways out. The administrator can revoke the pending invitations that won't be accepted, or the organization can purchase additional seats. Purchasing is open to Owners, Primary Owners, and members with a custom role whose Billing permission is set to "Can manage."